**Decision guide: `make deploy-infra` or `cdk deploy`?**

Anyone adapting the archived anthropics/riv2025-long-horizon-coding-agent-demo repository (the AWS re:Invent 2025 coding agent demo, no longer maintained) meets two commands that can deploy its AWS CDK stack. The Developer Onboarding Guide settles the choice: always use the make target.

**For any infrastructure deployment, run this:**

```bash
make deploy-infra
```

It supplies the correct `vpcId` and `agentCoreRoleName` automatically.

**Should bare `cdk deploy` ever be used?** No. Run directly with no context variables, it causes two problems: it creates a new VPC, and it attaches policies to the wrong role.

**Why those two variables?** `vpcId` points the stack at a VPC that already exists, and when it is missing a new one gets created, a default the guide warns against. `agentCoreRoleName` is required, and its value has to be `claude-code-agentcore-role`.

**What is the override syntax for?** Context variables are the stack's deploy-time settings, and each is overridden with a `-c` flag:

```bash
cdk deploy -c key=value
```

The keys available are `projectName`, `environment`, `vpcId`, `agentCoreRoleName`, `agentRuntimeId` and `logRetentionDays`. Knowing the syntax does not change the guide's instruction to deploy through the make target.

**What if the stack behaves differently from this description?** Trust the code. ONBOARDING.md is a snapshot generated from branch `main` as of `2026-02-25`, and it states that the code is ground truth and that the document should be updated wherever the two disagree.